Three files describe a new kind of agent to the openshell-policy quickstart (anthropics/claude-quickstarts). One is a starting policy with nothing in it yet, `policy.yaml`, containing `network_policies: {}`. Another is a single paragraph for the Claude reviewer about the agent's job, in `task.md`. The third is the access ceiling at `policy/profiles/<name>/ceiling.yaml`. Each edit is followed by `make sign PROFILE=<name> KEY=<file> SIGNER=<you@corp>` and then by `make check`. The quickstart calls this set of files a profile.